# Worked example: giving a finance team connectors in Claude Cowork

An admin at a Claude Enterprise organization is preparing Claude Cowork, Claude's product for delegated multi-step work, for a finance team that works mostly in M365 and Slack.

**Choosing connectors.** Connectors let Claude Cowork read, search and act on real work data in tools such as Slack, Google Workspace and M365. The admin opens the organization's connector settings in the admin console and prioritizes M365 and Slack, because users who can reach their everyday tools from day one onboard faster and raise fewer support requests.

**Passing the three gates.** Enabling a connector org-wide is only the first gate. The second is the user's role, which must include the connector. The third is the user linking their own account, which every analyst here must do, since this organization has not set up managed authorization through its identity provider.

**Checking role defaults.** Custom roles control connectors per group. The admin creates a Finance role, which starts at "Needs approval", meaning members confirm each call. An older custom role, Operations, was already in place and so was set to "Always allow" on every connector; it stays that way until someone narrows it. The admin reviews the Connectors tab of both roles. One manager is still on a built-in role and therefore sees every connector enabled org-wide, subject to the organization's tool policies for each connector.

**Handling an analyst in both groups.** Priya belongs to Finance and Operations. Roles are additive, so she gets the union of both groups' permissions. Both groups also carry a spend limit, and limits are not combined that way. The org-wide "Member limit from groups" setting (Organization settings > Usage, under Spending defaults) determines whether the higher or the lower one applies to her.